**Worked example: filling itinovo with an agency's existing material**

Suppose a small tour agency has a client spreadsheet, a hotel contract saved as a PDF, and a Word quote for a tour it sold earlier. It adds the itinovo CRM plugin from the Claude marketplace. The plugin includes the Itinovo Crm connector, which connects to api-crm.itinovo.com, and skills described on its listing that suit each of these files.

First comes the spreadsheet. The import-clients skill takes client lists from a spreadsheet, a CSV or another CRM's export. As it imports, it tidies names, countries and phone numbers. If some of these clients are already in itinovo, their records are updated, so the agency avoids duplicates.

Next is the hotel contract. With load-supplier-price-list, a price list or contract in PDF, spreadsheet or opened web page form is entered in itinovo as a supplier. The hotel's rates are stored by season, room, board and occupancy.

Last is the old Word quote. The offer-to-template skill converts a previously sold offer, whether a Word or PDF quote or an old programme, into a reusable template that runs day by day and includes its services. The same skill would accept the programme of a tour operator the agency works with.

From there, the listing says, the agency can ask Claude to draft a quote from a client's request, follow up quotes awaiting a reply, load supplier confirmations, and set up groups and events.